An agent whose job is to help developers build and improve other agents was the subject of an October 5, 2026 entry in Anthropic's "How startups build with Claude" series. The company behind it, Cresta, brought its expertise in AI-native customer experience into the product and built it on the Claude Agent SDK. The piece also covers how the team evaluates that agent with every new Claude model. The agent is called Conductor.